**I assumed Anthropic spins up a browser on its servers when Claude uses the browser tool, the way web fetch works. Do they then keep the pages Claude visited?**

The browser use tool doesn't work that way. Web fetch and web search are server tools that the Claude API runs for you, but browser use is a client-side tool. When Claude calls a member of `browser_toolset_20260801`, such as `navigate` or `read_page`, your application executes the call with its own browser automation. Anthropic runs none of the browser actions.

Anthropic also does not retain page content beyond standard API handling. The screenshots and page text that you return in tool results count as ordinary request content, governed by the standard retention policy or by your zero data retention arrangement.